Kwame, a junior technician at a city library, has been asked to fetch "the list of settings our management tool can control" for Claude Desktop. He has looked around the sign-in screen and found nothing obvious.

What he needs is a configuration template, a file that lists those settings without any values. The export is reached through the macOS menu bar, or on Windows and Linux through the application menu ☰ in the top-left of the sign-in screen:

1. Choose **Help → Troubleshooting → Enable Developer Mode**.
2. Choose **Developer → Export Configuration Template…**.
3. Clear the checkboxes he doesn't need. Every checkbox is selected when the window opens.
4. Export, and pick where to save the file.

If he clears nothing, the export includes both groups of settings and both formats.